Nadia, a backend developer at a travel company, remembers reading that a problem with cloud sessions at a usage limit had been fixed. She wants to tell her team whether that fix is still in place after their latest Claude Code update.

It was taken back out in version 2.1.339. Claude Code 2.1.337 had included a fix for repeated refused requests in cloud sessions that were at a usage limit. Release 2.1.339 reverted it because of a side effect: the fix could make Claude start again after the user pressed Stop.

For Nadia's team, this means that 2.1.339 doesn't carry the 2.1.337 fix for those repeated refusals. It also means that the change which could restart Claude after a Stop was removed in that release.